A freelance translator paying for Claude Pro read that the app's chat and its separate area for bigger jobs were being combined. He went looking through his settings for a switch and found none. Had he missed a step?

He had not. When Anthropic announced on September 16, 2026 that Claude Cowork, its space for bigger work, was merging with chat, it said there was nothing to turn on. The rollout went first to Pro, Max, and Ultra plans and covered both existing and new users on them. It was set to reach the Claude app on web, desktop, and mobile over the following weeks rather than all at once. A Pro subscriber like him only had to wait for the merged experience to arrive in whichever version of the app he used.